**Question first, then the attachment?**

*I've been building my Claude API messages the way I write emails: my question on top and the file underneath. A teammate flipped the order in code review. Does it matter?*

Your teammate's order is the recommended one. In a Claude API message, put the image block or the document block (the block that holds a PDF) before the text block, because Claude tends to give better answers when the image or PDF comes first. This is a tendency in answer quality, and the change is only a reordering of the `content` list. In Python, where `uploaded.id` is the file ID from an earlier Files API upload:

```python
content = [
    {
        "type": "image",
        "source": {"type": "file", "file_id": uploaded.id},
    },
    {"type": "text", "text": "How many birds are in this picture?"},
]
```